**Could Anthropic write to an existing object name under `review-cases/` in an EFS bucket? What about summaries?**

The policy treats them differently. The review role for an Enterprise Frontier Safeguards (EFS) customer-held S3 bucket has two write statements. `ReviewWritesCasesNamingTheKey` covers `review-cases/*` and has no `If-None-Match` condition, so it doesn't demand an unused name. `ReviewCreatesSummariesAndNotices` covers `review-summaries/*` and `review-notices/*` and does require `If-None-Match`, the header that makes S3 refuse a write onto a name that is taken. In other respects the conditions match: both require `aws:kms` encryption naming the stack's KMS key by ARN, and both exclude sessions whose source identity is `anthropic-efs-review-removal`.